Claude Platform on AWS and Claude Models on Google Cloud (Anthropic managed) are the options to note for AWS and Google Cloud developers who need the Anthropic SDK to trace Managed Agents with OpenTelemetry. Each lists Managed Agents as Available for all models. The remaining offerings on those clouds, namely Amazon Bedrock, Amazon Bedrock (bedrock-runtime), and Claude Models on Google Cloud (Google managed), have no Managed Agents entry and list SDK tracing for the Messages API alone.